**Claude for Nonprofits fundraising skills: other tasks**

The fundraising skills in Claude for Nonprofits, used in Claude Cowork, do more than find funders and draft grant reports. They also cover:

- checking fit for a grant (`/funder-and-grant-research`)
- writing a letter of inquiry or a proposal (`/grant-proposal-writing`)
- preparing for a funder call and following up (`/donor-and-funder-relations`)
- thanking donors (`/donor-and-funder-relations`)
- drafting a year-end appeal (`/donor-and-funder-relations`)

To start any of them, describe the task and share your documents.